A developer at a sports league wants to announce that staff can query the scheduling server from Claude. Her evidence is a log line reading `relay authenticated`.

That line proves less than she needs. On a Claude Enterprise MCP tunnel deployed with Docker Compose, `relay authenticated` in the `tunnel-client` log shows that Anthropic accepted the connect token. Only a tool call through the tunnel proves that the domain and the certificate are correct.

To get that proof, a member of the organization clicks **Connect** on the server's connector in claude.ai, signs in, and asks Claude to use one of its tools. Within 2 minutes, she runs:

```bash
docker compose logs --since 2m mcp-proxy | grep "request completed"
```

She finds the line with the connector's hostname in `request_host`. A `status` of `200` or `202` at the time of the request means the tunnel works.